`tres-tx-story`, titled TRES Transaction Story, is a skill in the TRES Finance plugin for Claude Code, a plugin for blockchain accounting workflows, ledger management and transaction analysis. The skill analyzes one blockchain transaction identified by its hash. It first fetches the transaction from TRES Finance, then renders a flow diagram showing all of the asset movements inside it, and finally explains in plain English what happened.